The QuickDesign skill's plan-summary gate (Gate 1, in anthropics/claude-plugins-community) rests on a stated reason: generation costs tokens and time, and once a job has started the user can't easily change its settings mid-flight. The skill applies this even when the brief hands over full parameters. In its view the confirmation pass still catches the generic settings a user is most likely to want to override, namely duration, resolution, audio on/off and aspect ratio.